**I'm a solo developer and I'll honestly only do one security thing this week. I've heard automatic updates matter most. True?**

That matches Anthropic's view. In its article "Preparing your security program for AI-accelerated offense," Anthropic tells people without a security team, including solo developers, small organizations and open-source maintainers, to turn on automatic updates for the operating system, the browser and every application that offers them. It calls this "the single most effective action available" and notes that it requires no ongoing effort. The same article explains that AI models are very effective at reversing a patch into a working exploit, so the window between a patch's release and an available exploit is shrinking.